Getting from a user's request to a finished option volatility report takes six stages in the LSEG Financial Analytics Plugin. Input is collected first, and the volatility surface is generated next. Option templates are then discovered, the option is priced, and realized volatility is computed, before the report is synthesized as the sixth and last stage. This sequence is the workflow defined for the plugin's `/analyze-option-vol` command in Anthropic's `anthropics/financial-services` repository.